**Checking whether a toolset tool is on in a Managed Agents response**

To find out whether an agent's `glob` tool is turned on, look through the `configs` of the `agent_toolset_20260401` entry that Create Agent returns (Claude API, `POST /v1/agents`, in beta under `managed-agents-2026-04-01`). Match on either `type` or `name`, since the two hold the same string, the tool's own name. The on or off state is the boolean `enabled`, and the policy governing the tool's execution is `permission_policy`. A disabled `glob` entry, with its policy field not shown, looks like this:

```json
{ "type": "glob", "name": "glob", "enabled": false }
```